**Q: What are "additional permissions" in the GPL v3, and what happens when one applies to only part of a program?**

Section 7 of the GNU GPL v3.0, the license text that anthropics/skills includes in THIRD_PARTY_NOTICES.md for FFmpeg 7.0.2, defines them as terms that supplement the License by making exceptions from one or more of its conditions. Those applicable to the entire Program are treated as though they were included in the License, to the extent they are valid under applicable law. When they apply to only part of the Program, that part may be used separately under those permissions, but the entire Program remains governed by the License without regard to the additional permissions.